**Pattern rule file has no effect**

A team that adds a YAML pattern file for the Claude Code security-guidance plugin, the plugin that has Claude review its own code for vulnerabilities, may find that the file changes nothing. A common cause is that Python cannot import PyYAML, and in that situation `security-patterns.yaml` is ignored even though it exists. Supplying the patterns in JSON is the recommended way around this, in a file named `security-patterns.json`.